Results that arrive late from a still-running tool call cannot be delivered to a Claude message thread that was newly created from a compaction summary. The summary in question is the `compaction` block produced by threshold compaction, a Messages API beta enabled with `compact-2026-01-12`. The restriction concerns async tools, whose calls may be unfinished when the summary is written.